A grants officer at a small nonprofit wants one agent to draft a funding landscape memo and another to check it. He has a single page of notes that mixes the assignment ("cover five funders") with his acceptance tests ("each funder needs a dollar range"), and he is unsure who should read what.

The `user.define_outcome` event of Outcomes in Claude Managed Agents (beta `managed-agents-2026-04-01`) has a field for each. The `description` goes to the writer agent and says what to make. The `rubric` goes to the grader, a second agent that only checks, and says how to check it.

```python
{
    "type": "user.define_outcome",
    "description": "Write a memo on five funders; save it to /mnt/session/outputs/memo.md.",
    "rubric": {
        "type": "text",
        "content": "Open /mnt/session/outputs/memo.md and confirm a dollar range for each funder.",
    },
}
```

The two texts should agree on where the memo lives and what format it takes.